**Which release of an npm-sourced plugin Claude Code fetches**

When a `marketplace.json` entry names an npm package and says nothing about its release, Claude Code fetches `latest`. To get something else, a marketplace maintainer can supply a single version, a semver range, or a dist-tag. That value belongs in the `version` field of the entry's `npm` plugin source. It applies to a plain package name in `package`; a name that already ends in a version, like `@<SCOPE>/<NAME>@2.0.0`, doesn't use the field.